**I'm fairly new to Claude Code. Say Claude has already started on a task and I realize it's trickier than I thought. If I type ultrathink at that point, does it still count?**

It does. When you type ultrathink in the Claude Code terminal while Claude is working, it raises the effort for the rest of the turn in progress. The word ultrathink is a keyword that can lift a single turn to xhigh effort while your session keeps its own effort setting. This works on Claude Opus 5.5, Claude Sonnet 5.5, Claude Haiku 5.5 and Claude Fable 5.1 through the Claude API, with Claude Code 2.1.311 or later.